**What an MCP server returns as a prompt**

To deliver a prompt, a Model Context Protocol (MCP) server on version 2026-07-28 returns an object with a list of `PromptMessage` entries in `messages` and a `resultType` string, neither of which can be omitted. The server may add a text `description` for the prompt, a `ResultMetaObject` in `_meta`, and further keys of any type. This object answers a `prompts/get` request, and its schema type is `GetPromptResult`.

```ts
interface GetPromptResult {
  _meta?: ResultMetaObject;
  resultType: string;
  description?: string;
  messages: PromptMessage[];
  [key: string]: unknown;
}
```